More than 700,000 lines of C#, over 200,000 automated tests each night and 17 years of upkeep by a small team describe the scale of one long-lived academic software project. By 2024 it carried the usual burdens of such projects: as developers turned over, some parts of the code had become untouchable. The project is Skyline, the open source protein analysis software of the MacCoss Lab at the University of Washington.